`ZOOM_CLIENT_ID` and `ZOOM_CLIENT_SECRET` are the two `.env` keys marked "Yes" in the Required column of the REST API environment variables reference in the Zoom plugin for Claude (`partner-built/zoom-plugin` in Anthropic's knowledge-work-plugins repository). The first holds the OAuth app identity for API access, and the second holds the OAuth app secret. Both values sit in one place: Zoom Marketplace -> OAuth app -> App Credentials.